Hana spent a month on a migration branch that touches most of her team's mobile app, and she wants an automated review before merging. She starts one, and it is turned down because of the amount of change.

The feature she used is ultrareview, Claude Code's review started with `/ultrareview` or `/code-review ultra`. It has a size limit on what it reviews, and it reports an oversized change in one of two ways:

```
Diff is too large for ultrareview
PR #<N> is too large for ultrareview
```

The first refers to a diff, the set of changed lines, and the second to a pull request, with `<N>` as its number. Either message names size as the obstacle, while GitHub connection problems have separate messages. Hana's request was for a pull request, so she saw the second form, and she splits the migration into smaller pull requests.